# Code review: the starting `config.py` of a new workshop breakout

A contributor to Anthropic's agent-sdk-workshop repository submits a new breakout, meaning an agent for one use case that attendees run and improve. The Python file `config.py` still carries the skeleton values:

```python
AGENT_NAME = "My Agent"

TOOL_CATEGORIES = [
    "knowledge",  # pick from COMPONENTS.md
]

SUBAGENTS = [
    "researcher",
]

SYSTEM_PROMPT = """You are a ..."""

DEFAULT_TASK = "The test prompt attendees will run first"
```

**Structure.** All five settings are present. `AGENT_NAME` names the agent, `TOOL_CATEGORIES` lists categories chosen from COMPONENTS.md, `SUBAGENTS` lists sub-agents, and `SYSTEM_PROMPT` holds the system prompt. `DEFAULT_TASK` is the test prompt that attendees run first.

**Requested change: fill in the placeholders.** The system prompt and the default task are still stubs. A starting config is expected to work out of the box, which means that it runs and its output is plausible.

**Requested change: stop short of polished.** While filling these in, don't tune the config to its best possible state. It should be intentionally imperfect, leaving attendees something to gain from adding a sub-agent or adjusting the prompt.

**Testing before approval.** Run every test prompt written for the breakout and confirm that the starting config works. Then follow the "what to tinker with" suggestions in your own README and check that they improve the results. An author who can't beat the starting config shouldn't expect attendees to, so keep iterating until the route from okay output to good output is clear.